`skill.prompt` and `session.append` are hooks for mods, the extensions that plug into Claude Code, and both changed in version 2.1.299. The `skill.prompt` hook now receives the skill's frontmatter, source, plugin name and file path. The `session.append` hook gained a `queue` door, which lets a mod make the transcript's queue records differ from the prompt as it was sent.